**Elicitation versus tool parameters in MCP**

Elicitation is a Model Context Protocol (MCP) client feature that lets a server ask the user for information while the server is processing a request. In protocol version `2026-07-28`, it is meant for moments when the user has to decide or provide something, such as confirming a deletion or choosing between two matching customers. Tool parameters, the arguments passed in a `tools/call` request, cover a different case: input that the model can take from the conversation. A server author picks between the two by asking whether the model can supply the value or the user must.